`http://localhost:8088/view` is the browser address of the bot's camera in the Agent Battle workshop (anthropics/cwc-workshops), where a Claude Managed Agent plays Minecraft. Once setup succeeds, the `/cwc-setup` command has Claude point the participant to that page and to the `AGENT = dict(...)` block in `my_agent.py`, which is the part they edit. Claude also tells them it is standing by and that typing `/cwc-fix` is the way to get help if anything breaks.